A farm co-op's harvest reporting bot, built on `claude-sonnet-5-6`, answered a yield question correctly, and its developer wants to explain to her manager how the co-op's packaged know-how got used along the way.

The know-how is an Agent Skill, a directory whose main instructions are in `SKILL.md`. Once a request triggers the Skill, Claude reaches its content through bash in three ways. First, it reads `SKILL.md` from the filesystem, which brings the instructions into the context window. Next, if those instructions reference other files, such as `FORMS.md` or a database schema, Claude reads them with additional bash commands. Finally, when the instructions mention an executable script, Claude runs it through bash and receives only the output; the script's code never enters context.

For the yield question, that could mean one read for the instructions, one for the harvest schema and one script run for the totals.